Human review of retained Claude data is a very narrow exception at Anthropic. Automated safety systems process retained data, for potential harm only, and a human reviewer can reach only the content that the automated system has flagged. When content is flagged for potential serious harm, a small, designated set of safeguards personnel performs the review. They work under contractual confidentiality with need-to-know scoping, and regulated data categories require two-person approval.